A formula assembled from relative row offsets breaks without any warning once a row is added to or removed from the table. A reader of the code also cannot confirm that it is correct, since nothing says which line item each offset reaches:

```python
formula = f"=B{row-15}/B{row-19}"  # What is row-15? What is row-19?
```

The delivered Excel file then becomes very difficult to debug. For these reasons, hardcoded offsets and magic numbers are labeled wrong in datapack-builder, a skill in the investment-banking plugin of anthropics/financial-services.